Hannah, a platform administrator, is drafting her company's plan for Claude Fable 5. She would like the API to hand blocked requests to a different model automatically, and she needs to know where that works and which backup models she may name.

The feature is server-side fallback in the Messages API, a beta turned on with the `server-side-fallback-2026-06-01` header and a `fallbacks` list. According to the Claude Cookbook guide published June 9, 2026, it was supported on two platforms: the Claude API and Claude Platform on AWS. It supported a single model pair, falling back from Claude Fable 5 (`claude-fable-5`) to Opus 4.8 (`claude-opus-4-8`). Anthropic said at the time that it expected to expand this.

Hannah's plan therefore lists Opus 4.8 as the backup. The other documented way to fall back is client-side logic built on the Anthropic SDK helpers.